`response.stopDetails()` in the Claude Java SDK describes a refusal in structured form, with a `category()` and an `explanation()`. A response includes it when `stopReason()` equals `Optional.of(StopReason.REFUSAL)`. Unwrapping takes three `.ifPresent(...)` calls: one for the details object and one for each of its two fields.

```java
response.stopDetails().ifPresent(details -> {
    details.category().ifPresent(category -> System.out.println("Category: " + category));
    details.explanation().ifPresent(explanation -> System.out.println("Explanation: " + explanation));
});
```